**Troubleshooting Reference: Reading a recalc.py Report**

`recalc.py` is the formula recalculation script that comes with the xlsx skill of the `excel-demo` agent in anthropics/claude-agent-sdk-demos. It runs on Linux and macOS and configures its own LibreOffice macro on the first run. Each run recalculates the formulas of all sheets, checks every cell for Excel errors, and reports error counts and locations as JSON.

| Field | Content |
|---|---|
| `status` | "success" or "errors_found" |
| `total_errors` | Total error count |
| `total_formulas` | Number of formulas in the file |
| `error_summary` | Present only if errors are found |

Inside `error_summary`, each error type has a `count` and a list of `locations`:

```json
"#REF!": {
  "count": 2,
  "locations": ["Sheet1!B5", "Sheet1!C10"]
}
```

A `status` of `errors_found` starts a loop: the skill has Claude inspect `error_summary`, correct the errors and run the script again.

| Error | Meaning |
|---|---|
| `#REF!` | Invalid cell reference |
| `#DIV/0!` | Division by zero |
| `#VALUE!` | Wrong data type in a formula |
| `#NAME?` | Unrecognized formula name |

Several pitfalls on the skill's checklist help prevent these problems. Denominators should be checked before `/` is used in a formula, and links between sheets should follow the `Sheet1!A1` format. Null values are detected with `pd.notna()`. A search should cover all occurrences instead of stopping at the first, and fiscal-year data often sits far to the right, in columns 50+. For testing, the skill advises trying formulas on 2-3 cells first, confirming that all referenced cells exist, and including zero, negative and very large values.